**`server.tool(...)` is merely discouraged in v2 of the MCP TypeScript SDK, right? I'd like to leave my old calls alone for now.**

No, it is gone. Version 2 of the SDK (`@modelcontextprotocol/server`) removed `server.tool(...)`, `server.resource(...)` and `server.prompt(...)`, which existed in v1 (`@modelcontextprotocol/sdk`). The v1-to-v2 table in the mcp-builder skill of Anthropic's anthropics/skills repository marks all three as removed and names their replacements. Tools are now registered with `registerTool`, resources with `registerResource`, and prompts with `registerPrompt`. The old calls therefore have to be rewritten as part of moving to v2. While rewriting tool calls, wrap each input schema in `z.object({...})`, since v2 servers don't use v1's raw-shape schemas.